**When written steps need code beside them**

An operations engineer at a freight company wants Claude to process shipping documents. Most steps can be described in words, but one needs a small program, and some rare cases need long explanations. She would like to see how someone else arranged such a mix.

The `pdf` skill in Anthropic's skills repository is a working example of a custom skill with scripts. A skill is a folder with a `SKILL.md` file of instructions and optional supporting files. The `pdf` skill contains:

- instructions
- two reference files for less common tasks
- a `scripts/` folder that Claude runs to fill forms and extract tables

She can read it at github.com/anthropics/skills/tree/main/skills/pdf, keep its folder layout and frontmatter, and replace the instructions with her own. Scripts belong in a skill only when a step needs code.